Currency figures in a travel-expense app need today's exchange rates, so the developer tells Claude to fetch them from a rates website inside its script and to add a currency package first. Neither step works.

Both requests run into the networking rules of the Claude API's code execution tool, the sandboxed container in which Claude runs Bash commands and Python code. Internet access is completely disabled for security, and no outbound network requests are allowed. As a result, Claude can't download or install additional packages at runtime, and only the pre-installed libraries are available.

The fix has two parts. The app's own backend fetches the rates and includes them in the message it sends to Claude. The conversion logic then uses what the container already has, such as pandas and numpy for the arithmetic and python-dateutil or pytz for matching expenses to dates.